A network engineer is skeptical of proxy filtering, since a program might simply ignore the proxy and connect directly. He asks what closes that route on Linux and on Macs.

Anthropic Sandbox Runtime (`srt`) makes the host's proxies the only channel, by a different method on each system. On Linux, the network namespace of the sandboxed process is removed entirely. All network traffic must therefore go through the proxies running on the host, which listen on Unix domain sockets that are bind-mounted into the sandbox; requests are routed via the filesystem. On macOS, the Seatbelt profile (the sandbox rules that `srt` generates for `sandbox-exec`) allows communication only to a specific localhost port. The proxies listen on that port, creating a controlled channel for all network access, and they enforce the domain allowlists and denylists.